Seeing who belongs to an Anthropic organization, changing a member or taking one out are all jobs for the members resource of the Claude Admin API. The resource is spelled "users" rather than "members" in its identifiers. Over HTTP it lives at `/v1/organizations/users`. On the command line it is `ant beta:organization:users` followed by `list`, `update` or `remove`, and Python code calls methods with those same three names on `client.beta.organization.users`.